**Q: If I start a Claude Code cloud session from Claude Desktop instead of the browser, does that bring it under our BAA? What about using it from my phone?**

No on both counts. Claude Code cloud sessions are not covered under Anthropic's Business Associate Agreement (BAA), whether they start from Claude Code on the web or from Claude Desktop. Claude Code in the Claude mobile app is not covered either. Four beta features have the same status: Claude Code Review, Claude Code Security, Claude Code Computer Use and Claude Code Remote Control. On Claude Enterprise, the terminal (via Enterprise sign-in) and the Code tab of Claude Desktop are eligible with the HIPAA configuration applied or with zero data retention for qualified accounts.